**Design note: instructions, memory and display in Cowork on third-party deployments**

Scope: Claude Desktop v18.19841.1 (2026-12-01), third-party (3P) deployments. Cowork runs tasks, and their commands run in Cowork's workspace.

**Where shared instructions belong.** The release stopped `~/.claude/CLAUDE.md` and `~/.claude/rules` from loading in Cowork and Chat under one condition: `allowedWorkspaceFolders` lists the home folder or a folder above it. In that configuration, instructions meant for every Cowork task go in Global instructions in Settings.

**How instructions are cached.** Prompt caching in Cowork improved with Bedrock, Vertex AI, Foundry and gateways. The instructions that every task shares were cached apart from each task's own instructions, which allowed a new task to reuse the shared part.

**How the workspace uses memory.** On Windows, Cowork's workspace began to take memory as it needed it. The gain was that it could start on computers that were low on memory. The cost appeared later: if memory ran out, a command could fail after a long wait or the workspace could stop, usually with no message about memory. Support staff therefore cannot rule out memory on Windows merely because no such message appeared.

**How content stays visible.** Settings gained an Accessibility group. One option let popups stay on screen until the user closed them. Turning off Dynamic conversations kept every message of a long chat on the page.